The `*.` wildcard in `allowed_hosts` extends a Claude Tag credential to subdomains. With `*.example.com`, both `api.example.com` and a deeper name such as `eu.api.example.com` match, while `example.com` on its own does not. A plain entry has no such reach: `api.example.com` matches that single host and nothing else. These rules apply to Bundle credentials in the Claude Tag API, a beta that is available only to Claude Enterprise organizations.